The repository access check on a Claude Code self-hosted runner runs again each time a session starts on a runner. A read-only repository that was skipped after a refusal therefore isn't lost for good: once the runner's git identity has read access, the next start clones it. Skipping applies to runners with no `checkout` hook. Before v2.1.274, each of these refusals failed the session start. Self-hosted environments, which run cloud sessions inside your network, are in public beta on Team and Enterprise plans.